# Retrospective: why our one-line upgrade to Claude Fable 5.2 wasn't finished

**What we shipped to staging.** Our Python agent fills in supplier order forms through computer use, calls the Claude API, and uses the advisor tool, in which an executor model is paired with an advisor model. The upgrade from Claude Fable 5.1 touched only the executor's model ID:

```python
model = "claude-fable-5-1"  # Before
model = "claude-fable-5-2"  # After
```

That edit was correct, since `claude-fable-5-2` is the ID that replaces `claude-fable-5-1`. The mistake was stopping there.

**What went wrong.** Requests came back with a 400 error because they still declared `computer_20251124`. Claude Fable 5.2 rejects that tool on every platform except Amazon Bedrock, and we run on the Claude API. Declaring `computer_toolset_20260801` instead was the fix.

**What we caught while reading the config.** The advisor had never been revisited. Once the executor is Claude Fable 5.2, the advisor's `model` must be `claude-fable-5-2` or `claude-mythos-5-2`. We set it to `claude-fable-5-2`.

**What we should have followed.** Five review items come after the ID change in a Claude Fable 5.1 to Claude Fable 5.2 migration:

1. Check whether the code edits history.
2. Check model switches.
3. Move computer use to the toolset.
4. Update the advisor.
5. Rerun the evals.

Our two defects were items 3 and 4. Items 1, 2 and 5 are now assigned to owners and must close before the production release.